A graduate student adapting Anthropic's email-agent demo wants to jump from a search result straight to the message it describes, without hunting through the inbox. The demo's `email-agent/agent/CLAUDE.MD`, in the repository anthropics/claude-agent-sdk-demos, covers this in its output formatting guidelines. It tells the agent to reference emails in the format `[email:MESSAGE_ID]`, because references written that way are clickable in the demo's UI.

The message ID keeps its angle brackets inside the square brackets. The guide's made-up example looks like this:

```
[email:<abc123@example.com>]
```

If the student writes her own instructions or sample outputs for the agent, she should follow the same shape: `email:` followed by the full message ID, angle brackets included, all enclosed in square brackets. The demo is intended for local development only and should not be deployed to production.